The memory tool runs on every Claude model, but its zero data retention (ZDR) eligibility is not unconditional: restrictions apply to Covered Models. A developer who plans to rely on ZDR while Claude stores and retrieves files across conversations should first check whether the selected model is a Covered Model. Being able to use the tool through the Messages API shows that the model supports it, which is a separate matter from whether the ZDR restrictions apply to that model.